`baseURL` and `apiKey` are TypeScript's names for the settings that aim Anthropic's standard SDK client at Claude in Amazon Bedrock. The URL is `https://bedrock-mantle.{region}.api.aws/anthropic`, and the key is a bearer token, the only authentication this path supports. Other languages spell the settings as follows:

| SDK | Standard client | Base URL | Token |
| --- | --- | --- | --- |
| Go | `anthropic.NewClient()` | `option.WithBaseURL()` | `option.WithAPIKey()` |
| Java | `AnthropicOkHttpClient.builder()` | `.baseUrl()` | `.apiKey()` |
| C# | `AnthropicClient` | `BaseUrl` | `ApiKey` |
| PHP | `Anthropic\Client` | `baseUrl` | `apiKey` |
| Ruby | `Anthropic::Client` | `base_url` | `api_key` |
| Rust | `Client::builder()` | `.base_url()` | `.api_key()` |